**If we go fully open on skills in Claude, does that mean nobody oversees anything?**

No, oversight continues, though users no longer need approval to publish. In the "Fully open" governance posture, users create personal skills and share skills and their own plugins both with peers and across the organization. Admins monitor skill adoption and usage and curate plugins. Champions, the enthusiastic adopters who lead uptake in their departments, run quarterly skill reviews. The settings in Claude's Organization settings > Plugins & skills (Policy tab) are:

- Skills: On
- User-created skills: On
- Skill sharing: On
- Publishing: Open

With Publishing at "Open", users publish freely to the org library.